An engineer at a conference organiser knows that attendees' browsers must present some signed credential to enter an embedded Zoom call, but she is unsure what format it takes, where to create it and what to sign it with.

The example in Pattern 3 of the guide "Retrieve Meeting Details and Subscribe to Events", from the partner-built Zoom plugin in anthropics/knowledge-work-plugins, shows it. The Zoom Meeting SDK signature is a JWT whose header is `{ alg: 'HS256', typ: 'JWT' }`. It is generated on the backend with the `jsrsasign` library and signed with the value of the `ZOOM_SDK_SECRET` environment variable:

```javascript
const KJUR = require('jsrsasign');

const header = { alg: 'HS256', typ: 'JWT' };

return KJUR.jws.JWS.sign(
  'HS256',
  JSON.stringify(header),
  JSON.stringify(payload),
  process.env.ZOOM_SDK_SECRET
);
```

The `payload` holds the SDK key, meeting number, role and timing fields, and the `return` sits inside the example's `generateSignature(meetingNumber, role)` function.